**Windows startup warning about having no shell tool**

The no-shell startup warning is a Windows-specific notice that Claude Code 2.1.287 added on October 1, 2026. It appears when denying the Bash tool also turns off the PowerShell tool. In that situation Claude is left with no shell tool at all, and the warning reports it when Claude Code starts.